Applying to an Anthropic verification program, such as the Cyber Verification Program, is how an organization asks for Claude's limited availability models. The application goes to whichever program covers the intended use case, and organizations without verification can't use these models. They handle 1M tokens of context and up to 128K output tokens. Two of them, Claude Mythos 5 and Claude Mythos 5.1, are priced at $10 per million input tokens and $50 per million output tokens. The third, Claude Mythos 5.2, is priced at $8 and $40.